An agent that holds a BigInt value, or a field that refers back to itself in a circular way, cannot be sent to Claude Code. Version 0.3.327 of the Claude Agent SDK for TypeScript began turning such options away as a breaking change. A developer who meets the refusal after upgrading should look at the option it names and correct it. The check covered every option that can't be sent, not only agents, and it applied to three entry points: `query()`, `startup()` and `prewarm()`.